**Which setting controls whether and how Claude reasons first?**

Suppose a team wants Claude to work through a scheduling problem before replying, and it runs `claude-sonnet-5-5` in one service and `claude-opus-4-8` in another. Both models support thinking on the Claude API. The team has three things to look up: how each of the two models treats a given configuration value, what the display defaults are, and which limits come with thinking. The first lookup is done per model, because what a value does is model-dependent. The place where the team configures this reasoning is the field named `thinking`.